**Our marketing team always ends up waiting on engineering for small things like landing pages. Is Lovable meant for that kind of workplace use?**

Its Claude Marketplace listing names that use directly. Under "Build internal tools," the listing says Lovable, the platform for building apps and websites through conversation, gives everyone in the workplace a way to build four kinds of things themselves: internal tools, landing pages, experiments and campaigns. It claims people can do this "without waiting for technical resources or competing with existing product priorities." By that account, a marketing team could make its own landing page or campaign in Lovable instead of queuing for engineering time.